**Do we need developers to build a Claude Cowork plugin?**

No engineering team is needed. Claude Cowork plugins, which specialize Cowork for a business function, are file-based and written in markdown. That format makes them portable, version-controllable and editable by anyone who can write a how-to doc.

Anthropic's own Legal plugin is an example of this. A product lawyer built it in an afternoon by pointing Claude at the team's existing memos, risk frameworks and policy documents.